**Did Anthropic show a concrete example of what per-role model limits look like for Claude Enterprise admins?**

It did, in the illustration for the July 1, 2026 Claude changelog entry on model entitlements, the beta feature that lets Enterprise admins control which models and effort levels users can use. The image showed a role's model access table with two models visible in the example. Opus 4.8 was capped at Medium effort, and Sonnet 5's effort menu was open on High. The picture is an example configuration for one role, showing effort settings listed alongside individual models. Admins can apply model entitlements to specific roles or to the whole organization from the model settings page in Admin settings.